**I assumed the web_fetch setting for links that users paste into messages takes `only` and `except` lists, like the settings for tool results in the Anthropic Terraform provider. Is that so?**

No, it is a two-way choice. In the `anthropic_beta_agent` resource, `web_fetch.url_sources.user_input` sets whether URLs in the text of user messages may be fetched by the web_fetch tool, and it accepts only "all" or "none". The default is "all", which lets URLs in user messages be fetched, while "none" removes user messages as a source of fetchable URLs.

The `only` and `except` lists belong to the two neighbouring attributes under `url_sources`: `client_tool_results`, for custom tools' results, and `server_tool_results`, for web_search and web_fetch results.